**Schema design: our company has two products, each with its own Claude OAuth app. Can one `sub` column identify a person in both?**

It can't. With Sign in with Claude (in beta, so subject to change), the ID token's `sub` claim stays the same every time a person signs in to one OAuth app, but each app receives a different `sub` for that person. This holds even between your own test and production apps. Within one app, `sub` is the right lookup key, and the email address isn't. Search your accounts for the `sub` in the validated ID token, and if an account already has it, start your own session for that user.